**Q: I assumed that only the people working our Safety Cases could read the flagged messages. Could other existing keys read them as well?**

Possibly, so check your key inventory. On Claude Platform, in some organizations, two kinds of key can read the flagged messages of Safety Cases: keys with the `read:org_audit` scope and keys with the `read:compliance_user_data` scope. Flagged messages are what your team reads when it investigates a Safety Case from Anthropic through the Safety Cases API, which is in beta as part of the Compliance API.

The reach can extend beyond one organization. Some of these keys can read the flagged messages of every organization that sits under their parent organization.